A second-year associate hears that her firm is looking at software that marks up contracts, and she asks her mentor what would be left for her to do all day. Anthropic's case study of Spellbook, a company whose Claude-powered agents draft and review contracts in Microsoft Word, addresses that question. It says the time lawyers recover lets them focus on why they got into law, and it names three things: judgment, negotiation, and strategy.

The recovered time is large in the case study's account, since an agreement that took 10 hours of work now takes about one. The work that shrinks is what Spellbook CEO Scott Stevenson described as reading every line to find issues and mistakes, editing manually, and copying and pasting between agreements. Stevenson also said, "AI is really good at issue spotting, and humans are not very good at it."